"Setup hook" and "setup CLI" are aliases of the setup component in Claude Platform's MCP tunnels (research preview), which is the `setup` binary included in the `mcp-proxy` image. Under programmatic access, the automated way of provisioning credentials, it runs alongside the tunnel stack of proxy and cloudflared containers. Helm deploys it as the setup Job, a pre-install hook, and Compose deploys it as the `setup` service, a profile. It provides `renew-cert` as well.